**Pre-Launch Checklist for an Agent Built on the Claude SDK Tool Runner**

Run through these items before shipping a custom-tool agent on the Messages API. The tool runner is the beta SDK helper that automates the cycle of API calls, tool execution and returned results.

**1. The loop style matches the requirements.** The runner is the default and is preferred over a manual loop. Custom logging, conditional execution and human-in-the-loop approval are reasons to write the loop by hand, and so are async tools, which the runner doesn't support.

**2. Risky tools are gated in the right place.** If a person must approve an action such as deleting a record, use the manual loop. An agent that remains on the runner should put the check in the tool's run function and return a "user declined" result without performing the action. That pattern holds in every SDK.

**3. The loop has a ceiling.** Set `max_iterations` to bound the whole run.

**4. Truncated turns have a recovery path.** The runner lets you change parameters per turn and retry, so raise `max_tokens` and re-run a turn that was cut short.

**5. No code relies on client-side compaction.** The runner's old option for it no longer exists in Python 1.0.0, or in the TypeScript and Ruby releases that send API version `2026-10-21`. Replace it with server-side compaction or with compaction at a time that you choose.

**6. On-demand compaction has its prerequisites.** `compact_before_next_turn()` requires `anthropic` 1.7.0 or later, and `compactBeforeNextTurn()` requires `@anthropic-ai/sdk` 0.127.0 or later. Both use the beta `compact-2026-09-04`, not the `compact-2026-01-12` beta of server-side compaction. Verify your model and platform under Availability at `https://platform.claude.com/docs/en/build-with-claude/compaction-on-demand`.